`updates` is an optional array on the `platform_telemetry_destination_updated` activity returned by the Compliance API endpoint `GET /v1/compliance/activities`. It lists field-level value changes to a telemetry destination in a fixed sequence: an `endpoint_url` entry if the endpoint URL changed, a `traces_endpoint_url` entry if the traces URL changed, a `traces_content_mode` entry if the content mode changed, and finally a `workspaces` entry if the workspaces type ("all", "include" or "exclude") changed. If none of those four changed, the array is empty.